`/ip-legal:fto-triage`, the freedom-to-operate triage skill in Anthropic's claude-for-legal ip-legal plugin, saves its memo in one of two places. When matter workspaces are enabled and a matter is active, it uses the matter's outputs folder:

```
~/.claude/plugins/config/claude-for-legal/ip-legal/matters/<matter-slug>/outputs/fto-triage-<subject-slug>-YYYY-MM-DD.md
```

Otherwise it writes to the practice-level outputs folder and surfaces the path to the user:

```
~/.claude/plugins/config/claude-for-legal/ip-legal/outputs/fto-triage-<subject-slug>-YYYY-MM-DD.md
```

If a matter is active, Claude also appends a one-line entry to that matter's `history.md`.